Every Monday, Ravi's operations lead asks for a record of the times the team's deployed agent setups were executed. Ravi expects the history to hang off the deployment in his TypeScript client and tries `client.beta.deployments.runs`, which he cannot find.

In the Anthropic TypeScript SDK, deployment runs for beta Managed Agents are a top-level beta resource of their own, `client.beta.deploymentRuns`. It has two methods:

```ts
client.beta.deploymentRuns.list({ ...params });
// GET /v1/deployment_runs -> BetaManagedAgentsDeploymentRunsPageCursor

client.beta.deploymentRuns.retrieve(deploymentRunID, { ...params });
// GET /v1/deployment_runs/{deployment_run_id} -> BetaManagedAgentsDeploymentRun
```

`list` has no ID as a leading argument and takes only the params object, so Ravi uses it for the Monday record. When the lead asks about one entry, he calls `retrieve` with that run's own ID, `deploymentRunID`. The SDK name is camel case, while the URL uses an underscore: `deployment_runs`.